**An analogy: the manager who writes instructions for an assistant**

Picture a manager who needs figures from several departments. One way to work is to request a report, read it, request the next, read that one, and so on. Traditional tool use resembles this routine: each tool call passes through the model as its own round trip. The other way is to write instructions once and let an assistant gather the reports, returning with a short answer. Programmatic tool calling on Claude Platform resembles the second way. Claude writes code, the code calls the developer's tools inside a code execution container, and multi-tool workflows need fewer round trips, less time and fewer tokens.

Mapped to the API, with a supported model such as `claude-sonnet-5-6` and code execution version `code_execution_20260120` or later, the steps are:

1. The instructions are Python code in which a tool is called as a function, possibly many times, with processing before and after.
2. The assistant is the sandboxed container that runs the code.
3. Asking a department is a tool call: execution pauses and the API returns a `tool_use` block.
4. The department is your application, which supplies the result so that the code resumes.
5. The short answer is the final output, which reaches Claude once all code execution is complete.

Good instructions include repetition and choices, such as "do this for every office" or "if the total looks high, fetch the details." Claude's code expresses these as loops, serial calls and conditions on intermediate results, and Claude is not sampled between the calls. The analogy has one limit: the container does not run your tools, since your application still produces every tool result.